**Q: What does sending several messages back to back look like in a Claude Managed Agents session, and how does the agent answer them?**

Open the session's event stream, send the messages one after another, then read that stream. In this TypeScript sketch, `openStream` and `sendMessage` stand for your own helpers that open the SSE connection and send a `user.message` event:

```ts
const stream = await openStream(sessionId);
await sendMessage(sessionId, "Summarize the README");
await sendMessage(sessionId, "Actually also check the CONTRIBUTING guide");
await sendMessage(sessionId, "And compare the two");
```

All three messages land in one session and are processed in the order sent. The agent responds to them as a coherent turn. Keep the stream-opening line first, since a stream delivers only events emitted after it opens.